To point Claude at a GitLab server your organization runs itself, first make sure the server can be reached from the public internet, because an Anthropic-hosted environment can't connect to one on a private network that has no public address. Then supply the server's hostname while adding the GitLab connector in Claude Tag. That hostname goes in the **Connect GitLab** form, on the **Advanced** tab, under **Allowed websites**. Adding the connector requires the **Owner** role or the **Claude Tag Admin** permission in the Claude organization.